**Create key**, in the **Keys** section of claude.ai's API settings page, starts a new Compliance Access Key for Claude's Compliance API. The page is at `claude.ai/admin-settings/api-access` and appears as **API** under **Organization settings**. After clicking it, you name the key, select one or more scopes, and click **Create**. The person signed in to claude.ai must be the organization's primary owner or an organization owner. These keys are available only to organizations in a Claude Enterprise tenant, with the Compliance API already enabled.